# Support thread: "Where is the Accept terms button for EFS?"

**Marek wrote:** We run Claude Models on Google Cloud (Anthropic managed) and want the Enterprise Frontier Safeguards (EFS) beta. I can't find anything to accept.

**Reply:** Start in the Claude Console at platform.claude.com/settings/programs. The Programs page has an **Enterprise Frontier Safeguards** card, and **Accept terms** normally sits on it. When the button is absent, choose **Open Verification Portal** on that same page and accept there. The portal can ask you to confirm the program requirements first.

**Marek wrote:** The portal's card says **View**.

**Reply:** Someone at your company has already applied. Open the application's page and look for **Finish setup**, which takes you to the terms. With no such button, you wait for the decision. A card reading **Apply** would have meant that you still need to apply.

**Marek wrote:** I found it and accepted. We still have no access.

**Reply:** Acceptance is one of two requirements. Anthropic also needs a record that your organization doesn't process protected health information (PHI), and an organization with that record can't have HIPAA readiness. Follow the portal's PHI prompts if it showed any. If it showed none, ask your Anthropic account team to add the record.

Check one exception before you confirm anything. A company that holds both a Business Associate Agreement (BAA) with Anthropic and Legacy Zero Data Retention (ZDR) shouldn't declare its current organization free of PHI, whether in the portal or through the account team. That company uses EFS in a new organization.

If the portal won't open, or none of this explains the missing access, go to your account team or Anthropic support.